**Motivation behind SEP-2484**

SEP-2484 (created 2026-03-27) addressed the absence of any mechanism keeping the Model Context Protocol (MCP) conformance suite synchronized with the specification. SDK maintainers translated English prose into code, and tests that arrived later sometimes showed two "compliant" SDKs disagreeing. A lagging suite also meant that an SDK could be "100% compliant" under SEP-1730, the SDK Tiering proposal, while missing major features. Tying tests to the SEP lifecycle makes the suite grow exactly as fast as the spec.